**`reconnect_max_attempts` and `reconnect_base_delay_ms`**

`reconnect_max_attempts` and `reconnect_base_delay_ms` control reconnection in the partner-built Zoom plugin's RTMS (Real-Time Media Streams) Bot guide. The example gives up once the attempt counter exceeds `reconnect_max_attempts`, and it computes an exponential backoff delay from the base value:

```javascript
const delay = this.config.reconnect_base_delay_ms 
              * Math.pow(2, this.reconnectionAttempt - 1);
```

When a bot reconnects multiple times and then gives up, the guide suggests increasing `reconnect_max_attempts`, for example to 5 instead of 3. It also suggests increasing `reconnect_base_delay_ms` if the network is slow.